A technical lead at an outdoor gear shop has to estimate how much code her team must write to put a shopping assistant in the store's app. She is looking at the shopping agent in Anthropic's repository anthropics/commerce-agents.

A deployment supplies two things to the `shopping_agent` package in `shopping-agent/core`. It implements `StorefrontBackend`, defined in `backend.py`, and it constructs a `ShoppingAgentConfig`, defined in `config.py`. The rest of the package is consumed as is.

Her catalog sells jackets in several sizes and colors, so the products also have to fit the package's product type. The file `docs/backends.md` covers mapping a catalog with options and variants onto `Product`. Business rules, authorization and compliance remain the responsibility of her deployment.